`{model}` is the placeholder in `inference.gateway.url` that marks where a self-hosted Claude Managed Agents server puts the model ID when it calls a gateway in `bedrock-invoke` format, which is Amazon Bedrock's InvokeModel format. The URL is the gateway's model route. Its scheme must be `https://`, and it must end in `/invoke`.

```yaml
inference:
  provider: gateway
  gateway:
    url: "https://llm-gateway.example.com/v1/model/{model}/invoke"
    format: bedrock-invoke
```